A museum's audio-guide agent streams responses from the Claude API. A response often begins with a request for an artwork's record, but the lookup starts only once the whole response has arrived.

Ordinarily that is correct: an agent loop checks the response's stop reason before it runs a tool. One deliberate exception exists. In a streamed response, every tool call ends with its own `content_block_stop` event, and an independent, read-only tool can be started at that moment. The artwork lookup qualifies; a tool that books a tour slot does not, because it changes something.

Two safeguards come with the exception. First, the parsed input is validated against the tool's schema before the tool is launched. Second, if the response then ends with any stop reason other than `tool_use`, the early result is discarded.